An IT administrator has to explain to colleagues what happens between the moment searches return from email, chat and documents and the moment a single reply appears. The knowledge-synthesis skill, in the enterprise-search plugin of Anthropic's knowledge-work-plugins repository, defines this stage, which it calls "The last mile of enterprise search." Its synthesis workflow starts with raw results from all sources, ends with a coherent answer with sources, and has six steps in a fixed order:

1. Deduplicate: merge the same information from different sources.
2. Cluster: group related results by theme or topic.
3. Rank: order clusters and items by relevance to the query.
4. Assess confidence: freshness × authority × agreement.
5. Synthesize: produce a narrative answer with attribution.
6. Format: choose the appropriate detail level for the result count.

The administrator can tell colleagues that merging, grouping and ordering come first, and that the narrative is written after confidence has been assessed.